# Worked example: following one ID-JAG through MCP Enterprise-Managed Authorization

Priya uses a Model Context Protocol (MCP) client at a company that runs the Enterprise-Managed Authorization extension. She wants to use an MCP server for ticket tracking.

**Sign-in.** Her client supports SSO, so she authenticates to it through the company's identity provider (IdP). The login produces an Identity Assertion, here an OpenID ID Token, though a SAML assertion would also qualify. The client stores it.

**Asking the IdP.** Next the client needs an Identity Assertion JWT Authorization Grant, or ID-JAG. It sends a Token Exchange (RFC 8693) request to the IdP's token endpoint with these parameters:

```text
requested_token_type: urn:ietf:params:oauth:token-type:id-jag
subject_token:        <Priya's stored ID Token>
subject_token_type:   <the type of that assertion>
audience:             <issuer identifier of the MCP Authorization Server>
resource:             <resource identifier of the ticket-tracking MCP Server>
```

The last two values name different parties: `audience` identifies the authorization server by its issuer identifier, and `resource` identifies the MCP Server.

**Checking the grant.** The client presents the ID-JAG to the MCP Authorization Server, which validates it. Typically that means confirming the JWT signature with the IdP's JWKS endpoint and examining the audience, the issuer and the expiration.

**The effect of `resource`.** Because the client included it, Priya's access token is audience-restricted to the ticket-tracking server. The parameter could have been dropped, since it is optional, and the outcome would then have depended on the authorization server. It might have applied a default resource, for example, or refused the request with the RFC 8707 error `invalid_target`.